`review-notices/` holds the Safety Notices that Anthropic writes as files in Enterprise Frontier Safeguards (beta), with one file per notice. A Safety Notice is a message from Anthropic that can concern your Safety Cases, its requests to investigate a set of messages. Triage staff and reviewers both need read access to this Case bucket prefix. Alert on each new file here as well as in `review-cases/`, so the team can respond promptly. The prefix names are as they appear on Amazon S3.